**How to run a command with srt's MXC backend**

The Anthropic Sandbox Runtime (srt) has an experimental Windows backend that runs commands in an MXC BaseContainer. The OS applies the filesystem and network policy for each command, which means no install step, no sandbox user and no changes to access control lists (ACLs).

1. **Check the host.** The Windows build must have the BaseContainer tier. srt never uses MXC's AppContainer tiers.
2. **Provide the SDK.** The backend works through `@microsoft/mxc-sdk`, an optional peer dependency that needs Node 24 or later, so install it yourself. If your program bundles the SDK, pass it to `initialize()` as the `windowsMxcSdk` option, an object with its `probe()` and `spawn()`; srt then does not resolve the package. Node 24 works. Bun needs a build whose `fs` streams accept `windowsHandle`.
3. **Select the backend** with `windows.backend: 'mxc'`.
4. **Start the command with `spawnSandboxed()`.** The SDK launches the process itself, and `wrapWithSandboxArgv()` throws under this backend.

```typescript
const proc = await SandboxManager.spawnSandboxed('npm test', { cwd })
proc.stdout?.pipe(process.stdout)
proc.stderr?.pipe(process.stderr)
const { exitCode, timedOut } = await proc.wait()
proc.dispose()
```

5. **Stop early if needed.** `kill()` ends the command along with everything it started.
6. **Handle refusal.** Every call first checks its own policy with MXC's probe and throws `backend_unsupported` if the host cannot enforce all of it. There is no fallback to a weaker policy or to the srt-win backend.

`spawnSandboxed()` accepts the same `commandId` and `commandText` as the options of `wrapWithSandboxArgv()`, so per-command network lists and violation attribution work as they do on the other backends.